Claude's memory tool on the Claude API serves agents that must save context across sessions. With it, Claude reads from and writes to a directory named `/memories`. The tool is client-side, meaning Anthropic defines it while the developer's harness executes it. One consequence is that the storage backend behind `/memories` is something the developer has to implement.